A video-captioning company fences its Google Cloud projects with a network perimeter and filters access by IP address. Its developer has granted Anthropic's service accounts access to a new bucket and asks whether those fences need changing too.

The bucket is for customer-owned storage, the Enterprise Frontier Safeguards (EFS, in beta) feature that keeps a Claude workspace's Sealed Safety Data in the customer's own cloud account. Two checks apply beyond the IAM grants.

Where a VPC Service Controls perimeter exists, it needs an ingress rule that admits Anthropic's accounts to `storage.googleapis.com`, from any source. A rule limited to particular sources doesn't meet that requirement.

Where IP filtering or an IAM deny policy exists, it must not reach Anthropic's accounts. Those accounts are the seven EFS service accounts at `anthropic-storage-us.iam.gserviceaccount.com`, such as `anthropic-efs-ingest` and `anthropic-efs-read`. Both checks belong to the policy step, before the bucket is created and tested.